Chapter by chapter, a bicycle manufacturer's pipeline on Claude Opus 5.6 writes owner's manuals from one large shared parts specification. Short chapters reuse the specification cheaply, but after the longest chapters it gets charged as fresh input.

Prompt cache lifetimes start counting when a request starts, so generation eats into them. If a chapter takes 4 minutes to generate, the next request has about 1 minute to begin before a 5-minute entry expires. A chapter that runs past 5 minutes between reads lands in the 5-60 minute window, where the 1-hour TTL's 2× write price pays off:

```json
{"type": "text", "text": "<parts specification>", "cache_control": {"type": "ephemeral", "ttl": "1h"}}
```

On Claude Fable 5.2, Claude Fable 5.1 and the Mythos counterparts, a keep-alive (re-sending the previous request with `max_tokens: 0` on the 5-minute TTL) is usually cheaper.